Question writing for a pub-quiz company already runs through Claude from the `quizzes` namespace of a self-managed Kubernetes cluster. Now the `newsletter` namespace needs access too, and a developer proposes loosening the existing match pattern until it covers both.

Workload Identity Federation (WIF) calls for the opposite approach. A federation rule maps a pod's service account token to an Anthropic service account, and its `match` block should be locked to the narrowest scope that fits the use case. A second namespace gets its own rule and its own Anthropic service account, while the first rule stays untouched:

```json
{
  "name": "newsletter-writer",
  "issuer_id": "fdis_...",
  "match": {
    "subject_prefix": "system:serviceaccount:newsletter:writer",
    "audience": "https://api.anthropic.com"
  },
  "target": {
    "type": "service_account",
    "service_account_id": "svac_..."
  },
  "workspace_id": "wrkspc_...",
  "oauth_scope": "workspace:developer",
  "token_lifetime_seconds": 3600
}
```

The new rule's `fdrl_...` ID goes into the newsletter pod's `ANTHROPIC_FEDERATION_RULE_ID`.